# Design note: a quiet Python agent on the Claude Agent SDK

**Goal.** Run an agent that fixes crashing bugs in `utils.py` without printing progress along the way, using the Claude Agent SDK for Python.

**Why this SDK.** With the Agent SDK, Claude executes tools directly rather than asking our code to implement them. The SDK also takes care of orchestration, tool execution, context management and retries. Our script is left with one responsibility, which is to consume the messages that `query` streams.

**Structure.** We keep the minimal Python pattern: imports from `claude_agent_sdk`, an `async def main()` that iterates over `query` with `async for`, and `asyncio.run(main())` to start it.

```python
import asyncio
from claude_agent_sdk import query, ClaudeAgentOptions, AssistantMessage, ResultMessage


async def main():
    messages = []
    async for message in query(
        prompt="Review utils.py for bugs that would cause crashes. Fix any issues you find.",
        options=ClaudeAgentOptions(
            allowed_tools=["Read", "Glob"],
            permission_mode="acceptEdits",
        ),
    ):
        messages.append(message)

    for message in messages:
        if isinstance(message, AssistantMessage):
            for block in message.content:
                if hasattr(block, "text"):
                    print(block.text)
        elif isinstance(message, ResultMessage):
            print(f"Done: {message.subtype}")


asyncio.run(main())
```

**Output handling.** Printing each message on arrival is optional. Nobody watches this job while it runs, so the loop only appends messages to a list, and the script reads that list once the loop is over.

**Credentials.** The `ANTHROPIC_API_KEY` environment variable has to be set in the shell that runs the agent. Putting the key in a `.env` file is not enough, as the SDK never loads such files automatically; we would have to load it ourselves before calling the SDK. If a run reports an authentication error such as `Not logged in` or `Invalid API key`, check that the variable is set in that shell.